Working on a Windows laptop, a logistics planner named Emeka pasted his project folder's address from File Explorer into the settings of Claude's desktop app, single backslashes and all. A coworker on a Mac typed just `weather` as the folder.

Both entries need fixing. In `claude_desktop_config.json`, where Claude for Desktop lists Model Context Protocol (MCP) servers, the path to a server must be absolute. Running `pwd` on macOS or Linux prints it, and `cd` does so in Windows Command Prompt. On Windows the JSON path must also use double backslashes (`\\`) or forward slashes (`/`):

```json
{
  "mcpServers": {
    "weather": {
      "command": "uv",
      "args": [
        "--directory",
        "C:\\ABSOLUTE\\PATH\\TO\\PARENT\\FOLDER\\weather",
        "run",
        "weather.py"
      ]
    }
  }
}
```

Emeka doubles each backslash in his real path. His coworker replaces `weather` with the output of `pwd`, in the form `/ABSOLUTE/PATH/TO/PARENT/FOLDER/weather`.